Connectors, skills and plugins carry over when a Claude Enterprise organization moves to unified Claude, the experience that brings chat and Cowork together. Users keep the ones they already have. One exception applies to tools that are local: some of them need the Claude desktop app open on the user's computer.